An advisor consultation in Claude Managed Agents (beta), where the primary thread asks another model for mid-turn guidance, typically produces five events in this order:

1. `session.thread_created`
2. `session.thread_status_running`
3. `agent.thread_message_received`, which carries the advice
4. `session.thread_status_idle` with `stop_reason: end_turn`
5. `session.thread_status_terminated`

This order is the usual one rather than a guarantee, since the advice can arrive after the idle or terminated event.